**Should my Claude Managed Agents agent run in Anthropic's sandbox or on my own servers? I assumed self-hosting is always the safer choice.**

The recommended secure default for Claude Managed Agents (beta) is a cloud sandbox. Pick a self-hosted sandbox only when the agent's tools must run on infrastructure you control.

The sandbox is where the agent's tools execute, and its location decides who secures it. With a cloud environment, Anthropic does. With a self-hosted sandbox, isolation and hardening become your responsibility, and you set traffic limits in your own firewall. Environment variable credentials are also unavailable with self-hosted sandboxes. Unless you have a concrete requirement to run tools on your own infrastructure, stay with cloud.